`with_raw_response` is the string that locates raw-response call sites when upgrading the `anthropic` Python SDK from 0.x to 1.x. Two companion searches go with it, because 1.x removed the `LegacyAPIResponse` class: `LegacyAPIResponse` itself and `_legacy_response`, which turn up annotations and imports of that class.

```
rg -n -F "with_raw_response"
rg -n -F "LegacyAPIResponse"
rg -n -F "_legacy_response"
```